**Q: We get vendor paper every week and I compare it to our standards by hand. Does Anthropic have a walkthrough for doing that with Claude?**

Yes. Claude Academy has a contract redlining use case, filed under Legal, that runs in Claude Cowork and is listed at 15 minutes. You give Claude an incoming contract, such as an MSA, along with your team's contract playbook. Claude goes through the agreement clause by clause and rates each one green, yellow or red against the playbook. For the clauses that deviate, it drafts redlines, meaning proposed edits to the contract language, that you can send back to the counterparty.